Bad alert rules and unanswered alerts are both addressed for teams using @Claude in Slack for oncall. Claude drafts a fix to a bad rule for a person, but only where the team's policy permits it. Alerts that got no response can be covered in a scheduled morning review, which is optional. Both belong to alerts monitoring, one part of the `incident-investigate` skill in Anthropic's claude-tag-oncall plugin.